**`Edit` and Bash tool changes in Claude Code 2.1.89**

The `Edit` tool in Claude Code was changed in version 2.1.89 to work on files viewed through `Bash` with `sed -n` or `cat`, without requiring a separate `Read` call first. The Bash tool was improved in the same release to warn when a formatter or linter command modifies files that were previously read, which prevents stale-edit errors.